Financial professionals who want to price a bond, analyze a yield curve, evaluate a foreign exchange carry trade, value an option or build a macro dashboard inside Claude have a marketplace plugin meant for that work. It opens direct access to LSEG's market data and analytics from within Claude. In the Claude plugin marketplace it is listed under the name LSEG.